Priya is a tenant administrator for Claude for Government. A tool she inherited runs on a key that her predecessor created in the tenant admin portal, and she wants to replace it.

A key created in the tenant admin portal is rotated or revoked in that portal, by a tenant administrator. Priya goes to **Settings > Admin API keys** there; if the portal shows **Settings > Compliance API keys** instead, she uses that page.

The steps match those for keys in the organization admin portal. To rotate, she creates a new key with the same read choices, switches the tool over, confirms that data still arrives, and revokes the old key. To revoke, she finds the key by the last characters in the **Key** column, clicks **Revoke** in its row, and clicks **Revoke** in the dialog. Revoking is immediate and can't be undone.